**Prototype on the Claude API, production on Google Cloud: will my biggest prompts still fit?**

*My coding agent was built and tested against the first-party Claude API, and it often fills most of the context. Production will run on Claude Models on Google Cloud (Anthropic managed). A coworker told me that cloud versions usually get a different limit.*

Not on this offering. A given Claude model has the same context window, meaning the amount of text in tokens that it can work with in a request, on Claude Models on Google Cloud (Anthropic managed) as on the Claude API. Prompts that fit in testing fit in production when you call the same model. The limit is listed per model, so look it up again if you switch models.